**When `email_verified` is `true` in sign-in with Claude**

`email_verified` is set to `true` in a sign-in's ID token, given the `email` scope, in three cases for signing in with Claude (a beta service on Claude Platform):

* The person signed in to Claude with Google, and Google reports the address as verified.
* The person used their organization's single sign-on (SSO), and the address is on one of the organization's verified domains.
* The person signed in with an emailed sign-in link or code that Anthropic sent to the address.